A presentation specialist is given a buyout spreadsheet with no shading of its own and asks what backgrounds Claude will apply. The lbo-model skill in Anthropic's anthropics/financial-services repository sets a default fill palette for LBO (Leveraged Buyout) models, which applies unless the user or template specifies other colors:

- Section headers, such as Sources & Uses, get dark blue `#1F4E79` with white bold text.
- Column headers, such as Year 1, get light blue `#D9E1F2` with black bold text.
- Input cells get light grey `#F2F2F2` or just white.
- Formula cells stay white with no fill.
- Key outputs get medium blue `#BDD7EE` with black bold text. These include IRR (internal rate of return), MOIC (multiple on invested capital) and Exit Equity.